A data analyst wants a spreadsheet listing where each of her organization's Claude Tag Bundles was attached in Slack and when. Every call to the beta Attach Bundle endpoint of the Claude API returns a Bundle Target, the record of one Bundle attached to one place, and it holds the columns she needs. `type` is `"slack_channel"` or `"slack_workspace"`, `id` identifies the Bundle Target, and `created_at` is the date-time the Bundle was attached. A channel target also has `slack_channel_id`, starting with `slch_`, which is the channel object's `id` and not Slack's `channel_id`. A workspace target has `slack_workspace_id`, starting with `slws_`, in its place.

```json
{
  "id": "id",
  "created_at": "2019-12-27T18:11:19.117Z",
  "slack_channel_id": "slack_channel_id",
  "type": "slack_channel"
}
```